`file_name`, `media_type`, and `size_bytes` describe the upload in an Inference hooks file frame (Claude Enterprise; file checks are in beta). `file_name` comes from the caller or the upload route. Long names can be cut, usually keeping the extension, so the characters just before it are unreliable. `media_type` is best effort: read from the bytes where possible, otherwise the caller's claim, else `application/octet-stream`. `size_bytes`, an integer or null, can be caller-reported and is `null` when Anthropic doesn't know the size at send time.